Before approving a cluster-management plugin, a game studio's technical director named Kofi wants a complete inventory of what it exposes. He has already noted the tools whose names begin with `kubectl_` and the three Helm chart tools, and he asks what remains.

Eight tools remain in the Kubernetes MCP Server, the Claude marketplace plugin that connects to a Kubernetes cluster and manages it via kubectl:

```
ping
cleanup
explain_resource
list_api_resources
node_management
exec_in_pod
port_forward
stop_port_forward
```

None of these carries the `kubectl_` prefix or has Helm in its name, so sorting by name puts them in a group of their own. Two form a pair by name, `port_forward` and `stop_port_forward`. The listing gives these eight by name only, without descriptions. Kofi adds them to the kubectl-prefixed tools and to `install_helm_chart`, `upgrade_helm_chart` and `uninstall_helm_chart` to finish his inventory.